**Our code picks a random thinking budget between 2,000 and 6,000 for each Claude Haiku 4.5 request as an experiment. Will prompt caching still help?**

Less than you'd hope. With extended thinking, the deprecated setting that gives Claude a fixed thinking budget through `budget_tokens`, a change to that value between requests makes cached messages miss. The direction doesn't matter: moving from 6,000 down to 2,000 causes a miss just as moving up does. Cached tools and system prompts can miss as well, so the loss may reach beyond the conversation history. To run the experiment and keep cache hits, choose one budget when a conversation starts and send that same `budget_tokens` value on every later request in it.